**Where a Console Admin API key and an `org:admin` token diverge**

A Claude Console organization offers two credentials that both reach the whole organization, but they are not interchangeable. One is the Console Admin API key, a stored secret. The other is a token with the `org:admin` scope, which is short-lived and acts as a person or a service account. The token suits someone working at a terminal, or an automated job on a platform that has an identity provider. With no scope other than `org:admin`, it has no ability to call Claude.

Consider an administrator with four tasks for the afternoon.

*Managing service accounts and federation* requires the token. A Console Admin API key can't do this work.

*Inviting a new member* is a sensitive action. By default, sensitive actions are also limited to tokens, so the administrator uses the token again.

*Reading the Compliance API's Activity Feed* reverses the picture, because only the key can read it. One more condition applies: the Compliance API had to be enabled before the key was created. If the administrator's key is older than that, it can't read the feed, and a newly created key has to take its place.

*Reading the IP allowlist* is something the Console Admin API key can do, using Admin API endpoints that are in beta.

The first and third tasks have no credential in common, so finishing the list takes both a token and a key.